**`budget: { cost: 5 }` in a Claude Approvals classifier**

The `cost` key under `budget` caps a single run of a custom Claude Approvals classifier. Add it to the classifier's `def.yml`:

```yaml
budget: { cost: 5 }
```

Approvals stops the run when its estimated spend reaches that many US dollars, here $5. The stop is based on an estimate, so the bill can be higher. With no `budget`, the cap is $10, which is also the maximum. Claude Approvals is in public beta for Team and Enterprise organizations.